**Surely listing web fetch in `configs` just to switch it off is harmless? I want it explicitly disabled on Bedrock as a precaution.**

It isn't harmless: the request fails. Web search and web fetch are not available in Claude Managed Agents on Amazon Bedrock (beta). If the `configs` of the agent toolset, the agent's built-in tools, names either one, the API returns a 400 error, even when the entry only turns the tool off. In C# and Go the field is `Configs`.

Leave both tools out of `configs` entirely. Since neither built-in tool is available on Amazon Bedrock, there is nothing to disable. If the agent needs search, AWS's Web Search Tool is one of the MCP tools that come through Amazon Bedrock AgentCore Gateway.